**Q: Where does skill-creator keep its test cases, and am I right that the pass/fail checks aren't written at the start?**

You're right. The skill-creator skill in Anthropic's `anthropics/claude-plugins-official` repository saves test cases to `evals/evals.json` and writes just the prompts at first. Assertions, the checks evaluated against each run's outputs, are drafted later while the runs are in progress.

The file has a `skill_name` and an `evals` array whose entries hold `id`, `prompt`, `expected_output` and `files`:

```json
{
  "skill_name": "example-skill",
  "evals": [
    {
      "id": 1,
      "prompt": "User's task prompt",
      "expected_output": "Description of expected result",
      "files": []
    }
  ]
}
```

The full schema, including the `assertions` field added later, is in `references/schemas.md`.